A sign-in connection in the Sign in with Claude beta records a lasting link between an app and a user's Claude account. For sign-ins that ask only for sign-in scopes, the connection belongs to the user and not to an organization. There is also a limit per app: each user has at most one sign-in connection with a given app.